**Why are my cache counters zero after adding a system message?**

A developer testing mid-conversation system messages (`role: "system"` entries inside `messages`) on the Claude Messages API runs this Python request against Claude Opus 5.6 and finds `cache_creation_input_tokens` and `cache_read_input_tokens` both at 0.

```python
client = anthropic.Anthropic()

response = client.messages.create(
    model="claude-opus-5-6",
    max_tokens=1024,
    cache_control={"type": "ephemeral"},
    system="You are a code review assistant. Be concise.",
    messages=[
        {"role": "user", "content": "Review process() in utils.py for performance issues."},
        {"role": "assistant", "content": "Consider a generator for large inputs."},
        {"role": "user", "content": "Now review the calling code that invokes process()."},
        {
            "role": "system",
            "content": "From now on, every suggestion must include explicit type annotations.",
        },
    ],
)
```

**Is the request wrong?** No. The top-level `cache_control` field switches on automatic prompt caching, and the system message sits after a `user` turn at the end of the array.

**Then why is nothing cached?** The conversation is too short. Caching starts only when the prompt meets the minimum cacheable prompt length, and until the history grows that far both counters remain 0.

**Could the counters be empty for another reason?** Check for `cache_control`. Caching is opt-in, so a request with neither the automatic field nor an explicit breakpoint caches nothing, and each call is billed the regular input token price for the whole conversation.

**Does the appended instruction break the cache once it exists?** It does not. The turns ahead of it keep the same bytes, so the request that introduces the typing rule reads them from cache and skips reprocessing them.

**Should the `system` argument be removed now?** Keep it. The reviewer persona applies to every turn, which is the job of the top-level field. In-conversation system messages are for instructions that matter only later, or that have to be added while the cached prefix stays valid.